More than half of a $2.92 USD attempt went to advice: consultations cost $1.55 USD, and the model doing the coding cost $1.36 USD. Without any advice, that same model at the same `high` effort cost $1.38 USD per attempt, which means the consultations were almost entirely added spend. This breakdown comes from Anthropic's internal agentic-coding benchmark, where the configuration scored 90.1%. It paired Claude Opus 5.5 as executor with the released Claude Fable 5.1 as advisor.